**Auth header use in the C# Mantle client**

Use of an auth header was not in the first release of the Mantle client for Amazon Bedrock in the Anthropic C# SDK; it was added afterwards, on 2026-04-14, in version 0.4.0 of the package. The client had first appeared on 2026-04-07, when Anthropic.Bedrock 0.2.0 introduced the Bedrock Mantle client.